**Q: Zoom's background image library has its own folder scopes, so Digital Signage folders must have a dedicated folder resource as well, right?**

No. In the Zoom plugin's granular OAuth scopes reference (anthropics/knowledge-work-plugins), Digital Signage content folders have no resource of their own and share the `digital_signage_library_contents` resource with content items. Adding, updating and deleting a digital signage content folder all use the write scope, and getting one uses the read scope:

```
zoom_rooms:write:digital_signage_library_contents:admin
zoom_rooms:read:digital_signage_library_contents:admin
```

Both are also listed with `:master` in place of `:admin`. The dedicated folder resource you are thinking of, `background_library_folder`, belongs to the Zoom Rooms background image library.